A wedding-photography platform writes captions with Claude, and its hosting may move between providers next year. The developer is drafting one setup guide for a job that collects the cases Anthropic sends for investigation, and she wants to know which steps stay the same.

These are Safety Cases, fetched through the Safety Cases API, a beta part of the Compliance API. Step one is identical everywhere: turn on the Compliance API if it's off. The credentials then differ:

| Platform | Authorization | Credential |
| --- | --- | --- |
| Claude Platform | Scopes granted automatically | Console Admin API key, created while the API is available to the organization |
| Claude Platform on AWS | IAM actions for Safety Cases, plus two AWS STS actions | AWS credentials |
| Claude Models on Google Cloud (Anthropic managed) | IAM permissions for Safety Cases | Google Cloud credentials |

Her guide gets one shared opening step and three branches.